Updating general key permissions is only part of the IAM work when an Amazon S3 bucket for Enterprise Frontier Safeguards (beta) switches encryption keys. For customer-owned storage whose roles you built yourself, all roles but one need to be able to use the replacement key, and that includes any write condition that refers to the key by name. Two roles carry such conditions: `transcripts` and `review`. The one role you leave out of the change is `media-erasure`.